**Q: My MCP server supports OAuth. Am I right that the plugin entry only needs a type and a URL, with no auth fields?**

That's right. For an OAuth-enabled MCP (Model Context Protocol) server in a Claude Code plugin, no additional authentication configuration is needed, because Claude Code handles the OAuth flow. The authentication reference in the plugin-dev toolkit's mcp-integration skill shows this minimal entry, where the URL is a placeholder for your server's address:

```json
{
  "service": {
    "type": "sse",
    "url": "https://mcp.example.com/sse"
  }
}
```

The entry has no `headers` object and no credentials. The automatic flow applies to SSE and HTTP servers.